Access to self-hosted Claude Managed Agents is granted on request. To ask for it, get in touch with your Anthropic account team. There is a second case for people whose organization has been through that step: if you are a member of a Claude Console organization that already has access, sign in to the Claude Console at `https://platform.claude.com` and switch to that organization.